**Our UI shows what the agent says between tool calls. Since trying Claude Opus 5.5 on Managed Agents, some of those notes are gone and I see empty thinking events. Did we break our stream handling?**

Probably not. On some models, Claude Opus 5.5 among them, longer text written between tool calls might not be delivered to your client in Claude Managed Agents (beta). Where you'd expect an `agent.message` event, an `agent.thinking` event arrives, and that event carries no text.

The remedy is in the prompt. If users see these progress updates, instruct the agent to hold each one to a short sentence. It's worth checking this behavior before you switch an agent to a new model.